**Q: Our router sometimes moves a conversation off Claude Fable 5.2 mid-session. No errors, but the next turn seems slower. Is something being lost, and can I see it?**

Reasoning may be getting dropped. When a router switch, a client-side retry, or a classifier refusal fallback moves a conversation from Claude Fable 5.2 to another model, Claude Fable 5.1 included, the API drops the thinking blocks that model can't read. The request succeeds, and you aren't billed for the dropped input tokens. The new model works without that reasoning, which can raise cost and latency on the first turn after the switch.

To observe the drops, send the `thinking-binding-controls-2026-08-01` beta header. The response's `input_transformations` then lists each dropped block with `reason: "model_binding_mismatch"`.